Claude's present tokenizer, first introduced with Claude Opus 4.7, fits roughly 555k words or 2.5M Unicode characters into 1M tokens. Models from before that change fit about 750k words into the same token count. These are approximate conversions, useful for judging how much text a 1M-token context window, such as the one on Claude Sonnet 5.6, can hold.